Environment constraints for Agent Skills on the Claude API are those of the code execution container that runs them. There are three. The container has no network access, so a Skill's scripts cannot call external APIs. Packages cannot be installed at runtime, which limits scripts to what is pre-installed. The environment is isolated as well: each request gets a fresh container unless it specifies the ID of an existing one.